Two questions drive a pattern consistency audit in Claude Cowork: where does this design pattern appear in the design files, and where is it built in the product? To search component libraries and shipped files for each instance, Claude uses the Figma connector. To locate the implementation and the owner of that surface, it uses the GitHub connector. The user adds one connector for every tool Claude should work with and decides what permissions and access it has.